If Claude asks to list a directory through a shell command, which machine runs it? With the `bash` tool on the Claude API, execution is handled by the application's code. The same holds for a file edit requested through `text_editor`, a scratchpad operation through `memory`, a desktop action through `computer` and a browser action through `browser`. Anthropic's contribution to these five is the published schema, which is why they are known as Anthropic-schema tools.